A profile name that doesn't exist was passed over by v0 of the Claude API TypeScript SDK, `@anthropic-ai/sdk`. Version 1 treats it as a failure, which surfaces as an `AnthropicError` on the client's first request. The identical error comes from an argument-free `loadConfig()`, which follows the same credential order as the client. The setting to check is the `ANTHROPIC_PROFILE` environment variable, which has to name an existing profile.